When Anthropic's command-line tool reads input from a file, it sends the filename and content type, a behavior introduced on 2026-04-23. Memory for Managed Agents (abbreviated CMA) entered the tool's API coverage on that date too, as a public beta. Both changes belong to version 1.3.0 of the `ant` CLI from the anthropics/anthropic-cli repository.